**BAA, PHI and the EFS terms on Claude Platform**

*My understanding was that signing a Business Associate Agreement with Anthropic clears health data for every feature. We have one, plus Legacy ZDR. So I accept the EFS terms on our current org and we're done?*

That understanding is wrong for Enterprise Frontier Safeguards (EFS, in beta). On Claude Platform, accepting the terms gives EFS access only to organizations that don't process protected health information (PHI), and a Business Associate Agreement (BAA) makes no difference to that rule.

Because your company has both a BAA and Legacy Zero Data Retention (ZDR), use EFS in a new organization. Don't confirm that the current organization is free of PHI. That holds for both channels: the Verification Portal and your Anthropic account team.